**What `modernize-verify` reads before inventing fresh inputs**

`/code-modernization:modernize-verify`, a Code Modernization plugin command, tests modernized code on fresh inputs that development did not use, and what Claude reads to design them depends on the kind of move. For a rewrite, it reads `cases.json`, `BUSINESS_RULES.md` and the deliberate deviations in the notes. An input that hits such a deviation is a difference for a person to approve, not a defect. For an uplift, no rules or cases exist, so Claude reads `DELTA_CATALOG.md`. When the uplifted code is a library, an input is one call with one argument set, saved as one output per call or per site.